A legal operations manager, Deniz, has learned that the person responsible for the company's email drafting assistant changed teams. She needs to correct one entry in the EU AI Act register without touching the rest. In the ai-inventory skill of Anthropic's claude-for-legal ai-governance-legal plugin, the argument `edit <id>` handles this: Claude is instructed to show the current record, ask what to change, update one field, confirm and write.

The skill accepts five arguments:

```
[list | add | edit <id> | classify <id> | show <id>]
```

With no argument, or with `list`, it shows the inventory table. `add` runs the Add interview for a new system. `classify <id>` runs the classification walk-through on an existing record, updating its role, tier and the basis for each. `show <id>` displays the full record. The `<id>` is the system's identifier, such as `sys-002`.